**Finding a dataset that ships with a pre-trained model**

Mapping query cells with scArches (single-cell architecture surgery) requires a pre-trained reference model, and some public datasets come with one. After confirming in the dataset documentation that a model is available, a user downloads both the reference dataset and the model, loads it, and then maps the query:

```python
model = scvi.model.SCANVI.load("cellxgene_model/")
```

The scvi-tools skill in Anthropic's bio-research plugin describes this route in its scArches guide, which says that many datasets on CellxGene, at cellxgene.cziscience.com, offer such models.